**`claudeCode.escapeStopsClaude`**

The `claudeCode.escapeStopsClaude` setting lets the `Esc` key stop Claude in the middle of a turn in the Claude Code VS Code extension. It defaults to `true` and requires extension v2.1.330 or later. With the setting off, you click **Stop** to interrupt Claude. `Esc` keeps its other jobs in that case: it still closes menus, and it still declines permission requests and questions.